**Q: How does the Prior Authorization Review skill tell which template is for which decision?**

It reads the file name. The Prior Authorization Review skill, the Claude Code skill for payers in anthropics/healthcare, looks for a keyword tied to each decision type:

- Approval letters: the name contains "approval" or "approve"
- Denial letters: the name contains "denial" or "deny"
- Pend letters: the name contains "pend" or "pending"

A pend letter is the one that lists required documentation and gives a deadline for submitting it. A file called `medicaid_pend_notification.txt` counts as a pend template because "pend" appears in its name, and `deny_letter.txt` counts as a denial template because of "deny".